Rollback, according to Anthropic's AI-native SDLC playbook, should be the most rehearsed path in the pipeline. The playbook describes it as a single command that the agent can run and that is exercised regularly in staging. It has to be proven in advance because the "closing the loop" play in Stage 6: Maintenance calls it when a control band, the expected range a script watches for a metric, is breached.